Marcus maintains an agent that works through a queue of warranty cases in one conversation. He wants old turns shrunk automatically at a standard threshold, he wants prompt caching left on, and he needs the exact request arguments.

Server-side compaction on the Claude API fits: it summarizes older turns once the conversation crosses a trigger, which defaults to 150K input tokens. The Claude Cookbook's pattern for the default trigger uses the Python SDK's beta method with two beta names:

```python
r = client.beta.messages.create(
    model=MODEL,
    max_tokens=2048,
    tools=TOOLS,
    messages=messages,
    betas=["context-management-2025-06-27", "compact-2026-01-12"],
    context_management={"edits": [{"type": "compact_20260112"}]},
    cache_control={"type": "ephemeral"},
)
```

Here `MODEL`, `TOOLS` and `messages` are Marcus's model ID, tool definitions and conversation history. The edit names no trigger, so the 150K default applies. The `cache_control` argument keeps prompt caching on, which lets later turns reuse tokens instead of reprocessing them.